# Notice to application teams: agent and client changes needed for self-hosted Claude Managed Agents 0.20.0

We are moving our deployment from 0.18.0 to 0.20.0. Please go through these items for every agent and client you own.

**Compare skill names across an agent and its subagents.** If two different skills share a `name`, for example a lead agent's `summarize` and a subagent's separate `summarize`, session creation fails on 0.20.0. Rename one or remove one.

**Trim your MCP tool lists.** The release allowed each model request to include as much as 256 KiB more of MCP (Model Context Protocol) tools' input schemas. You may pay more per request, and a request too large for the context window ends the session. Enable just the tools each agent needs.

**Fix how you detach an MCP server from a session.** Send one update that drops both the server and its toolset. Doing them separately gets a `400` error, and the agent's access remains in place. Check cleanup code that ignores error responses, since it would leave access open without telling you.

**Stop blocking on idle after a duplicate answer.** Retry logic can approve, deny, or return a result for a tool call that has already closed. Such a repeated answer might not be followed by `session.status_idle`. A client that waits for that event there can hang, so don't wait for it on closed calls.